Claude Home Screen widgets are created by describing them to Claude in a prompt. When Anthropic announced the beta feature on December 14, 2026, one of the example prompts it shared was for a meeting prep widget: "Make me a Home Screen widget with my next meeting, what I need to know for it, and a button to join." Anthropic noted that a user who starts from the same prompt may get a widget that looks different.